Hannah's team describes all its builds in text files and would rather not click through Visual Studio property dialogs for a new Zoom Meeting SDK application.

As an alternative to project properties, the Zoom plugin's Meeting SDK Windows reference gives a `CMakeLists.txt` template. The plugin is a partner-built Claude plugin in Anthropic's knowledge-work-plugins repository. The template needs CMake 3.16 at minimum and requires C++11. These excerpts show how it finds and links dependencies:

```cmake
cmake_minimum_required(VERSION 3.16)

project(ZoomMeetingSDK CXX)
set(CMAKE_CXX_STANDARD 11)
set(CMAKE_CXX_STANDARD_REQUIRED ON)

find_package(jsoncpp CONFIG REQUIRED)
find_package(CURL REQUIRED)

include_directories(
    ${CMAKE_SOURCE_DIR}/SDK/x64/h
    ${CMAKE_SOURCE_DIR}/SDK/x64/h/meeting_service_components
    ${CMAKE_SOURCE_DIR}/SDK/x64/h/rawdata
)

link_directories(
    ${CMAKE_SOURCE_DIR}/SDK/x64/lib
    ${CMAKE_SOURCE_DIR}/SDK/x64/bin
)

target_link_libraries(YourApp
    sdk.lib
    JsonCpp::JsonCpp
    CURL::libcurl
)
```

`YourApp` is the executable that the full template declares with `add_executable` before linking. Both `find_package` calls look for packages installed with vcpkg, the C++ package manager. Hannah should note that every SDK path is written for `x64`.